A rule that blocked requests carrying the header `X-Team: sandbox` worked for months and then stopped matching. Jonas, who maintains the rule, finds that a colleague recently added two lines to the environment of Claude Code's self-hosted Agent Proxy:

```bash
export SELF_HOSTED_AGENT_PROXY_REDACT_HEADERS=X-Team
export SELF_HOSTED_AGENT_PROXY_REDACT_QUERY_KEYS=token
```

The first line explains the symptom. For headers named in `SELF_HOSTED_AGENT_PROXY_REDACT_HEADERS`, the Agent Proxy gives Anthropic's checks the value `redacted-by-agent-proxy` in place of the real one. `SELF_HOSTED_AGENT_PROXY_REDACT_QUERY_KEYS` does the same for query parameters, on a best-effort basis. Neither variable has a default.

A rule that blocks requests by comparing a redacted value stops matching, for headers and query parameters alike. The check saw `redacted-by-agent-proxy` and never `sandbox`. Jonas has to choose between redacting `X-Team` and blocking on its value, so he removes it from the list and restarts the proxy.